`PairedDelta.significant` is a boolean in hillclimb state schema v2 (claude-api skill eval reports) that is true when the Wald confidence interval over the per-case deltas excludes zero. A per-case delta is the variant's mean minus the reference's mean on one case. The other four members of the type are numbers:

```ts
{
  mean:  number,
  ci_lo: number, ci_hi: number,
  n:     number,
  significant: boolean,
}
```